# Design note: what `/login` can and cannot repair in Claude Code

Whether Claude Code's `/login` command fixes an authentication error depends on where the problem is located.

**On the account.** `Your account is on hold` means the Claude account has been suspended. Claude Code says `can't use Claude Code` when the hold surfaces during renewal of a saved login, and `can't sign in to Claude Code` when a browser sign-in reports it. Logging in again with that account does not help, because the account carries the hold. Details and appeals are at https://claude.ai/restricted. In the meantime `/login` with another, unaffected Claude account works, as does an unaffected key in `ANTHROPIC_API_KEY`.

**In a credential profile.** An Anthropic credential profile stores a login credential that can expire. If the keyless Console sign-in or the Claude Platform CLI's `ant auth login` wrote it, `/login` renews it on a machine that offers the keyless sign-in: pick the Anthropic Console account, then **Sign in with your Console account**, and the expired credential is replaced. Members of an organization that turned off sign-ins without an API key switch to an API key instead. For a profile made by some other tool, the same menu choice creates an API key and leaves the profile unchanged, so the renewal has to happen in that tool. An administrator-provisioned credential needs a new one from the administrator.

**In machine policy.** When managed settings require the Claude apps gateway (Cloud gateway) sign-in, `/login` is how a user meets the requirement. A user who believes the requirement is wrong for the machine asks its administrator to remove `forceLoginMethod` and `forceLoginGatewayUrl` from those settings.